Lena, an account executive, is in back-to-back client meetings and falls behind on replies that have to come from her. She likes the idea of handing some to an assistant, but she has avoided it because she does not want anything going out in her name without her say.

Claude Tag addresses this. It is the product that adds Claude to a channel in a team workspace like Slack, for Team and Enterprise accounts. Claude Tag works from its own accounts when it makes changes in the team's tools. It can also access individual tools and respond on a person's behalf when that makes sense, and in those cases it asks for permission every time. Lena should expect a fresh permission request on each occasion, not one approval that covers all later replies.